`adapt-prior-model.md`, the Claude for Manufacturing file that describes adapting an existing CAD model into a new document, states what has not been tested. The open, save-as-new and untouched-check calls have not been run through the connector in the repository, for either `design-space-explore` or `rfq-to-quote` path B. The file tells Claude to say so wherever a run depends on those calls, and not to report the prior model as untouched without the step 7 read of its version number.